**Q: The four-step idea behind Claude tool use made sense to me, but once I started coding it for Amazon Bedrock I got lost jumping between pieces. Am I missing something?**

That confusion is understandable, and it has a specific cause: the implementation doesn't follow the same order as the conceptual steps. The logical flow runs from initial request to tool request, data retrieval and final response. Each step requires specific code components, and you build them in a different order than they execute. The tool function, which fetches the external data, is often written first, yet it runs after the JSON schema has been sent and Claude's ToolUse part has come back. While coding, keep track of which step of the flow each piece belongs to.